**Q: I maintain a service that calls Claude through the Anthropic Java SDK, and we want to move up to version 3. I assumed the upgrade steps would be written out in the GitHub repo. Where should I actually look?**

Look in the Claude API docs. The Anthropic Java SDK, which lives in the `anthropics/anthropic-sdk-java` repository, has a version 3, and the way to upgrade to it is to follow the migration guide published in the Claude API docs. The repository's own migration page doesn't spell out the steps. It only sends you to that guide. Open the migration guide in the Claude API docs and work through it when you move your Java service to version 3 of the SDK.